**Messaging a Managed Agents session from the shell**

To get a line of user text into a Claude Managed Agents session from a terminal, combine three things: a URL on `api.anthropic.com` that includes the session's ID, headers for JSON, version, beta and bearer authentication, and a body with one `user.message` event. Together they form a Claude API call to the beta Send Events endpoint:

```bash
curl https://api.anthropic.com/v1/sessions/$SESSION_ID/events \
    -H 'Content-Type: application/json' \
    -H 'anthropic-version: 2026-10-21' \
    -H 'anthropic-beta: managed-agents-2026-04-01' \
    -H "Authorization: Bearer $ANTHROPIC_API_KEY" \
    -d '{
          "events": [
            {
              "content": [
                {
                  "text": "Where is my order #1234?",
                  "type": "text"
                }
              ],
              "type": "user.message"
            }
          ]
        }'
```